**Claude was partway through something in a Slack thread, then someone invited a vendor's team into the channel. Now it says the earlier session can't continue. How do I get it going again?**

Mention `@Claude` in a new thread. The Claude Tag notice reads "This channel is now shared with another organization through Slack Connect, so this thread's earlier session can't continue here". You see it because Claude was already working in that thread before the channel became a Slack Connect channel, meaning one shared with another company, and the old session can't carry on there.

Keep in mind that Claude is off in Slack Connect channels by default. If it stays silent, ask an admin to turn it on, or move to a single-workspace internal channel or a DM.